To find the override that a Claude workspace has for one model, list that workspace's entries through the Rate Limits API and check each `models` list yourself, as this Python SDK code does. Filtering by model in the request is available only for organization-level limits at `/v1/organizations/rate_limits`. The workspace rate limits endpoint doesn't take the `model` query parameter.

```python
client = anthropic.Anthropic()

for entry in client.organization.workspaces.rate_limits.list(
    "wrkspc_01JwQvzr7rXLA5AGx3HKfFUJ"
):
    if entry.models and "claude-opus-5-6" in entry.models:
        for limit in entry.limits:
            print(limit.type, limit.value)
```